A podcast-notes generator on Claude Opus 4.6 sends a hand-picked reasoning allowance with each call, and the developer wants to stop maintaining that number and let the model decide.

The first step in moving from extended thinking (a budget you set) to adaptive thinking (Claude determines when and how much to think) is an edit to one Claude API field. Set `thinking`, named `Thinking` in the C# and Go SDKs, to `{type: "adaptive"}` and include no `budget_tokens`. In Python the argument changes like this:

```python
# Before
thinking={"type": "enabled", "budget_tokens": 10000}

# After
thinking={"type": "adaptive"}
```

On models where thinking is always on or on by default, the field can be left out instead. Claude 5 and later models and Claude Mythos Preview think when it is omitted. Claude Opus 4.6 does not, so this request needs the explicit setting.